A product manager at a travel startup has a folder of ideas that were shelved because each needed several weeks of development the team could not spare. She asks whether any deserve a second look. One prediction in Anthropic's 2026 Agentic Coding Trends Report bears directly on that folder: "Timeline compression changes project viability." In the report's words, "Development that once took weeks now takes days." It draws two consequences from this. Projects that were previously unviable become feasible, and organizations can respond to market opportunities more quickly. If the prediction holds for her team, an idea rejected only for its length of development would need a fresh estimate. The statement is one of Anthropic's predictions under Trend 6, which concerns how coding agents reshape software development economics.